Claude Cowork tends to give functional leads their biggest return in work that was not happening at all, according to Anthropic's deployment guide. The guide contrasts doing the same work faster with doing work that mattered but was never a P0 and that nobody had time for. It offers three examples: regulatory monitoring across forty jurisdictions, per-account dashboards for sales managers, and a quarterly competitive sweep.